**Self-hosted Claude Managed Agents: what moves to the organization**

Self-hosted Claude Managed Agents put the full Managed Agents service on an organization's own infrastructure when it launched on November 12, 2026. The scope was wider than self-hosted sandboxes alone: the organization ran the whole service and stored its agents, sessions, and session history there. For model requests, the server called a provider of the organization's choosing. Anthropic was the default provider.